A manufacturer's PHP intranet summarises shift handover notes, and the IT group has set up Claude on Microsoft Foundry. The developer has a resource name and a key, but calling `new` on the Foundry client class is rejected and he can't tell where the key belongs.

The Microsoft Foundry client in the Anthropic PHP SDK keeps its constructor private. It is built through `fromEnvironment()`, which requires either `baseUrl` or `resource`:

```php
use Anthropic\Foundry;

$client = Foundry\Client::fromEnvironment(
    baseUrl: 'https://<resource>.services.ai.azure.com/anthropic/v1',
);
```

He substitutes his resource name for `<resource>` in the URL. The key goes in the environment variable `ANTHROPIC_FOUNDRY_API_KEY`, a different name from the `ANTHROPIC_API_KEY` that the standard client reads. Through at least version 1.22.0, `Foundry\Client` has no `->beta` and doesn't take `StructuredOutputModel` classes, the SDK's structured output helpers.